**Our engineers use Claude Code daily. I assume Claude Cowork isn't supposed to take its place?**

Correct. Anthropic's deployment guide says outright that Claude Cowork doesn't try to replace Claude Code. Claude Code remains the full development environment for engineers who are writing, testing or shipping software. It offers direct codebase access, plan and code modes, visual diffs, git integration, and local or remote environments.

The guide's sample tasks for Claude Code include shipping a feature across a multi-service codebase with tests, building a web application, and migrating legacy code. Cowork is aimed at knowledge work such as research, analysis and finished documents.